The head of a small research shop has begun an annual study late and fears that finishing it will leave no time to act on the findings. David Boyle, founder of Audience Strategies, described a similar squeeze on the "State of Electronic Music" report in Anthropic's case study. "The 2025 project wouldn't have been completed without Claude, given our late start and compressed timeline," he said. The case study treats what came next as more important: the team now finishes with energy to spare. Boyle said, "We're now much more effective advocates for the report and its findings." He listed what that allows: "We have the capacity to engage with policymakers, speak at industry events, and work directly with stakeholders to implement recommendations."